**`flag provided but not defined` in `ant` 2.0.0**

`flag provided but not defined` is the error that stops an `ant` command passing `--api-key` or `--auth-token` in version 2.0.0 of the CLI (Claude API version `2026-10-21`). Both flags had printed a deprecation warning since v1.27.0. They were removed because a command-line value is visible in shell history and process listings.

| Removed | Replacement |
| --- | --- |
| `--api-key <key>` | `ANTHROPIC_API_KEY`, `--api-key-stdin`, or `ant auth login` |
| `--auth-token <token>` | `ANTHROPIC_AUTH_TOKEN` or `--auth-token-stdin` |

```bash
export ANTHROPIC_API_KEY="$KEY"
ant models list
```